**Why did one extra key kill my whole load scenario?**

*I expected the MCP Inspector to ignore fields it doesn't recognize, as lots of JSON configs do. Instead I got `load_scenario_invalid` on this step:*

```json
{ "method": "tools/call", "tool": "search", "argument": { "query": "mcp" } }
```

Scenario files for `--load-scenario` are strict, and any unknown key in a step is an error. Here the key should be `args`. The strictness means that a typo such as `"argument"` fails the run, where ignoring it would have silently sent calls with no arguments. The accepted keys are `method`, `tool`, `uri`, `prompt`, `args`, `meta`, `weight` and `name`. Every problem with the file exits `1` with `load_scenario_invalid` before anything connects.